Result first, call second: a Claude Managed Agents (beta) stream can deliver the server's result for a custom tool call ahead of the call itself. A C# client that reacts to every call it sees would then execute a tool whose call is already answered. Remembering answered IDs prevents this. Whenever a `BetaManagedAgentsUserCustomToolResultEvent` appears, put its ID in a `HashSet<string>` and take it out of your collection of approved calls; later, ignore custom tool calls found in that set.

```csharp
if (e.Value is BetaManagedAgentsUserCustomToolResultEvent result)
{
    closed.Add(result.CustomToolUseID);
    approved.Remove(result.CustomToolUseID); // has a result, so don't run it
}
if (e.Value is BetaManagedAgentsAgentCustomToolUseEvent call && closed.Contains(call.ID)) continue;
```